Which instructions apply when you reach the Claude Console from Google Cloud and want to use your own Google Cloud KMS key? The ones written for Claude Platform: add the customer-managed encryption key (CMEK), verify it, and make the irreversible attachment to a workspace. The `roles/claude.admin` IAM role takes the place of Organization Admin in this case. The product that borrows the Claude Platform steps in this way is Claude Models on Google Cloud (Anthropic managed).